`AKS_OIDC_ISSUER` is a shell variable that stores an Azure Kubernetes Service (AKS) cluster's OIDC issuer URL while you set up Entra Workload Identity for Claude API access. The federated credential created later needs that URL. Set the variable after updating the cluster:

```bash
az aks update \
  --resource-group <RESOURCE_GROUP> \
  --name <CLUSTER_NAME> \
  --enable-oidc-issuer \
  --enable-workload-identity

AKS_OIDC_ISSUER=$(az aks show \
  --resource-group <RESOURCE_GROUP> \
  --name <CLUSTER_NAME> \
  --query oidcIssuerProfile.issuerUrl -o tsv)
```

Enabling workload identity also installs the `azure-workload-identity` mutating webhook. Manual deployment of the webhook applies only to non-AKS clusters.